`setup` is the installation skill in the Eksplane plugin, a Claude marketplace listing. Starting from a fresh checkout, it installs the Eksplane AWS/EKS platform. Its scope covers account prerequisites, cluster configuration, the network, the bastion and the private cluster. It is intended for people who want to set up or install Eksplane.